A marketing director dislikes a parody that borrows from his company's commercial. He admits the borrowing might be allowed, but he would like the complaint written today.

The takedown skill in the ip-legal plugin of Anthropic's claude-for-legal repository will not produce one on those facts. In `/ip-legal:takedown --send`, it asks the user to rate fair use as unlikely, debatable or likely, and records the answer in the notice file. If the answer is "debatable" or "likely," Claude is told not to draft and to route the matter to attorney review with this message: "Fair use is debatable/likely on these facts. Sending a takedown on a use that is protected by fair use is the exact §512(f) exposure the statute creates. Route this to counsel before any notice goes out." Only an "unlikely" rating lets the DMCA notice move to the next step.